A museum wants short exhibit captions drafted by an agent, with staff watching the agent's progress live from its very first step. The developer has already created a Claude Managed Agents session with the TypeScript SDK and needs the lines that start the work and follow it.

Three calls do this, in a fixed order: open the session's event stream, send a `user.message` event, then loop over the stream.

```ts
const stream = await client.beta.sessions.events.stream(session.id)
await client.beta.sessions.events.send(session.id, {
  events: [{ type: 'user.message', content: [{ type: 'text', text: 'Draft a caption for the bronze helmet.' }] }],
})
for await (const event of stream) { /* ... */ }
```

The message travels inside an `events` array, and its `content` is a list of blocks, here a single `text` block. Swapping the first two calls is risky, because the agent may emit its first events before the consumer is attached, and the staff view would miss them.